Eighteen tools make up the full list for the Claude connector that reaches the database of Taiwan's CNA (中央社). Fifteen of them sort into news, photo and video, fact-check and render groups, which leaves `o-info-search`, `cna-word-map` and `cna-translation-lookup` to complete the count. That connector is 中央社新聞 CNA TAIWAN NEWS, found at claude.com/marketplace/plugins/cna-mcp.